**Q: We run our Claude Managed Agents sessions in a sandbox that we host ourselves. A teammate told me those sessions can use memory stores too. Is that true?**

Your teammate is right. According to Anthropic's Claude changelog entry of August 19, 2026, Claude Managed Agents sessions running in a self-hosted sandbox can attach memory stores too. The entry also describes how the stores reach the sandbox: the Python, TypeScript, and Go workers download each attached store into it and sync changes back. This appeared in the same changelog entry that introduced `allowed_domains` and `blocked_domains` for an agent's `web_search` and `web_fetch` tools, and that entry lists API as its account type.